**`$.fs` and `$.process` additions for mods**

`$.fs` and `$.process` are the file and process calls available to mods, the plugin code that extends Claude Code. In Claude Code 2.1.333, released November 30, 2026, `$.fs` gained `$.fs.remove`, `$.fs.rename` and `$.fs.copy`, and `$.fs.write` gained byte writes. `$.process` received two new options in the same release, `terminal` and `sandbox`.